Several tools with "get" or "read" in their names sit in the tool list of a marketing analytics plugin for Claude, among them `get_today`, `get_dashboards`, `get_business_context`, `get_user_and_team`, `get_support_tickets`, `campaign_and_resource_get` and `read_audits_and_monitors`. Alongside them are `creative_picker`, `marketing_utilities`, `supermetrics_guide` and `contact_supermetrics`. These eleven tools are among those shown on the Claude marketplace page for Supermetrics Marketing Analytics.